An organization that wants old Claude conversations removed without staff action needs to check its plan. Removal by the organization's retention period is available on Enterprise, where a conversation goes either when that period removes it or when the staff member deletes it. Team works differently, since it lacks auto-delete. On Team, deletion by staff is what takes a conversation out of the account, and until then it stays.